A data engineer named Mei has a plugin with six skills for writing SQL migrations. To check whether it improves anything, she has been turning the plugin on and off by hand and pasting both sets of answers into a spreadsheet.

Claude Code, Anthropic's command-line coding tool, has a command for this job:

```bash
claude plugin eval
```

`claude plugin eval` compares output with and without the plugin, and it does so for the whole plugin. That makes it a fitting step before Mei submits to the Claude plugin directory, whose validation and scan check only how a plugin is built. It differs from `claude plugin validate`, which only checks that a plugin's files are well-formed and says nothing about the quality of the output.